**How long will the Claude Fable and Mythos models stay available?**

*We're on `claude-fable-5-1`. With 5.2 out, is ours being phased out? Same question for Mythos.*

`claude-fable-5-1` is still Active, meaning fully supported and recommended for use. The active Fable and Mythos models have these tentative retirement dates on Anthropic-operated platforms such as the Claude API:

| Models | Retirement not sooner than |
| --- | --- |
| `claude-fable-5-2`, `claude-mythos-5-2` | November 9, 2027 |
| `claude-fable-5-1`, `claude-mythos-5-1` | September 1, 2027 |
| `claude-fable-5`, `claude-mythos-5` | June 9, 2027 |

Each date is the earliest point for retirement, and none of these six models has been deprecated. Partner-operated platforms, namely Amazon Bedrock and Claude Models on Google Cloud (Google managed), set their own schedules.